`integrate-arcjet-guard-agent-framework-go` is a skill in the Arcjet plugin on the Claude marketplace. It integrates Arcjet Guard into Microsoft Agent Framework for Go, found at `github.com/microsoft/agent-framework-go`. The listing describes wrapping a `functool` or an MCP (Model Context Protocol) tool with `GuardTool`, and guarding every tool that an agent can see.